**Logging `agent.thinking` events from Claude Managed Agents, but there's no reasoning text in them. Wrong field?**

You aren't overlooking a field. `agent.thinking` is a progress signal telling you that the agent is thinking, and it does not carry the thinking content. A good use for it is a "working on it" indicator in your interface.

The text that the agent produces arrives in `agent.message` events, so log those to capture its output. Another event in the `agent` namespace may be useful in the same log: `agent.thread_context_compacted` reports that the conversation context was compacted.